A QA tester creates a scratch folder named `mnt` inside her temp directory for disk-image tests. When Claude Code goes to remove it, her allow rule doesn't approve the command:

```bash
rm -rf "$TMPDIR/mnt"
```

The folder's name, combined with the variable, is the cause. Claude Code treats a shell variable followed by one common top-level directory name, such as `mnt`, `tmp`, `usr` or `Users`, as a critical path, one of the targets it protects from `rm` and `rmdir`. If `$TMPDIR` expanded empty, the command would remove `/mnt`, a direct child of the filesystem root.

Once Claude Code recognizes the command as a critical-path removal, neither an allow rule nor a `PreToolUse` hook returning `"allow"` can approve it. How the removal is handled from there depends on the permission mode her session is in.